Searching an SDK for the word "event" returns far too many matches for the developer of a dental-lab order tracker. The desktop client is C#, a background service is Go, and both need the types belonging to Claude Managed Agents, whose names he has been guessing at.

A naming convention narrows the search. In the Anthropic Java, Go, C#, PHP and Rust SDKs, Managed Agents types carry this name prefix, where the asterisk stands for the rest of the name:

```
BetaManagedAgents*
```

The leading `Beta` matches the beta status of this SDK support. In Go the prefix appears on event types, for example, and in PHP on params. Searching for `BetaManagedAgents` works for both of his projects. For the desktop client, the C# SDK is distributed as a NuGet package, with its code in `anthropic-sdk-csharp`.